Why is the description column empty? Aisha, a data analyst at a publishing house, has built a dashboard from the list of her team's agent memory containers on Amazon Bedrock, and no row shows a description.

The cause is the shape of the list results. In the beta Memory Stores API of Claude Managed Agents for Amazon Bedrock, listing returns each `memory_store` as a `BetaManagedAgentsBedrockMemoryStoreListItem` object. That item has only a limited set of fields. Other fields, such as `description`, `metadata` and `backend`, are read by retrieving the store by its `id`.

Aisha's fix takes two steps. She lists the stores, then retrieves each one whose details she wants:

```
GET /anthropic/v1/memory_stores
GET /anthropic/v1/memory_stores/{memory_store_id}
```

The second request is where her dashboard reads the description, along with the metadata and backend if she adds those columns.